**Is `user_profile_id` alone enough to get Enterprise Frontier Safeguards on an Amazon Bedrock request?**

No. Enterprise Frontier Safeguards (EFS) keeps retained prompts and responses in customer-controlled storage. On Amazon Bedrock, each end customer with EFS has their own Bedrock project, linked to a user profile that identifies them to Anthropic. Every EFS request has to name both.

The two mistakes behave differently. If you name the project but omit the profile, or send a profile other than the linked one, the request fails with a 400 error. If you leave out the project, the request can be served without EFS, and no error tells you so. A request carrying only `user_profile_id` falls into that second, silent case.